Before giving a Claude Platform workspace its own encryption key, an administrator should know that the workspace will then be required to retain data. The condition deserves attention in advance, because a key can't be removed or replaced after it is attached. It applies to a workspace that uses a customer-held key for Anthropic's encryption of certain data at rest, which is the feature named customer-managed encryption keys (CMEK).